Runway (runway.team), the mobile release connector for Claude, supports four kinds of agent work. Users can ask agents for information about their org, apps and releases. Agents can take actions that move releases forward. They can also interact with builds and buckets in Build Distro, and users can manage their team and organization in Runway through the integration.